**Comparing the Scores on the job-post-builder Interview Rubric**

The interview guide reference in the job-post-builder skill, part of Anthropic's small-business plugin (GitHub repository anthropics/knowledge-work-plugins), covers building an interview guide and scoring rubric. It credits a good guide with less bias, more consistency and sharper debriefs, since everyone has evaluated the same things the same way. The rubric scores each competency from 1 to 5.

| Score | Label | Meaning | Ownership & Accountability example |
|---|---|---|---|
| 5 | Exceptional | Exceeds bar; would be a top 10% hire for this competency | Proactively spotted a problem no one asked them to solve, drove it to resolution, documented learnings for the team |
| 4 | Strong | Clearly meets bar; evidence is specific and compelling | No anchor given |
| 3 | Meets bar | Adequate evidence; some gaps but nothing disqualifying | Reliable follow-through on assigned work and early risk flags, but did not typically expand scope independently |
| 2 | Below bar | Significant gaps; would need close management in this area | No anchor given |
| 1 | Does not meet bar | Clear deficiency; would be a blocker for this role | Waited for direction; examples were vague about personal versus team contribution |

Scores 3 and 4 both meet the bar and differ in the quality of evidence, which is adequate at 3 and specific and compelling at 4. Scores 1 and 2 both fall short, but a 2 signals a need for close management, while a 1 would block the candidate from the role.

Meeting the bar is not the whole decision. The reference's debrief framework asks "Would we be excited to have this person on the team?" and not just "Did they clear the bar?"